**Q: Replies from Claude Fable 5.2 are too long for our UI. Lowering effort should shorten them, yes?**

Probably not by much. On Claude Fable 5.2, effort has little influence on how long the assistant's response in a turn is. It governs how much the model thinks, how many tool calls it makes, how long the turn takes, and overall token use.

Reply length and tone are prompting matters. State what you want, for example short answers of a few sentences in a plain tone. The reverse holds too: if replies are too brief, ask for more detail in the prompt, because raising effort is unlikely to lengthen them much.